"Running on AWS" doesn't settle how memory stores behave in Claude Managed Agents, since two separate platforms fit that description. Memory stores are the beta feature for cross-session agent memory. If store calls take `agent-memory-2026-07-22` and sessions on self-hosted environments are barred from attaching a store, the platform is Claude Platform on AWS. If requests take `managed-agents-2026-04-01` and access goes through service-run memory tools, the platform is Amazon Bedrock.